An appeals form for a comic script workshop has blanks to fill: what happened to the account, why, since when, and until when. Moderators currently type these in from memory.

Retrieving the member's user profile from the Claude API with `GET /v1/user_profiles/{id}` supplies the answers. The profile's `enforcement_actions` list holds its open enforcement actions, and each entry has five fields:

* `id` identifies the action.
* `type` is `restriction` or `ban`.
* `reason` fills the "why" blank.
* `opened_at` is the time the action opened.
* `expires_at` is a time or `null`.

The form's "until when" blank must therefore cope with `null`. Only open actions are listed, so a resolved one won't appear. The list is missing from responses if the `anthropic-beta` header includes `user-profiles-2026-09-04` or an earlier user profiles beta.